**Q: My Claude Code scheduled task skipped a run and turned itself off with a notice about usage credits. I never disabled it. What happened?**

The model set on the task requires usage credits on your plan. In that case, claude.ai can skip the next run of a cloud scheduled task and turn the task off. You have two ways forward, both on the task's detail page:

* Turn the task back on, which means it will use usage credits.
* Change the task's model first, then turn the task on.

Order matters for the second option: pick the different model before you turn the task back on. Usage credits are turned on at claude.ai/settings/usage, and on Team and Enterprise plans an admin turns them on for the organization at claude.ai/admin-settings/usage.